If you already know which Claude Code plugin you want and would like it in all your projects on this machine (user scope) without being asked to confirm, there are two quick ways in a terminal session, both needing v2.1.339 or newer. One is to choose the plugin from the suggestions that `/plugin install` offers. The other is to type the full plugin name and marketplace after the command, for example `/plugin install commit-commands@claude-plugins-official`.